**Progress updates and zero data retention**

Progress updates are the short notes that supported Claude models, Claude Opus 5.6 and Claude Sonnet 5.5 among them, write in `thinking` blocks between tool calls. The feature is in beta, with the header `thinking-display-updates-2026-08-18`. It is eligible for zero data retention, abbreviated ZDR. That eligibility has one stated exception: restrictions apply to Covered Models.